Customers of a small shop that sells mechanical clock kits keep asking how the escapement works. The owner, who also maintains the website, wants a moving demonstration on the product page but has no animator and no modeling skills.

Claude Opus 5.6 suits this job through two new capabilities. It can build 3D scenes, simulations, and animated explainers, and it does so by writing code. It can also reason about how physical parts fit and work together, which matters when a wheel, a pallet, and a pendulum have to interact correctly.

The owner describes the parts in a request to Claude Opus 5.6:

```text
Write code for an animated explainer of this clock's escapement. Show how
the escape wheel, pallet, and pendulum work together.
```

The result is code, which the owner runs and compares with the real kit before publishing.